Six tools make up one scientific-figure connector in the Claude marketplace. Two have "session" in their names: `custom-figure-create-session` and `custom-figure-get-session`. Another two have "preview" in theirs: `custom-figure-get-preview-job` and `custom-figure-confirm-preview`. The set is completed by `search-biorender` and `render-figure`. Together these are the tools of the BioRender connector, which lets users search the BioRender library, find their files and generate new figures from Claude.